**The quick-exit pattern**

The quick-exit pattern, as given in the plugin-settings skill of the plugin-dev toolkit (anthropics/claude-plugins-official), makes a Claude Code hook stop when its plugin is not configured for the project. The hook tests whether the plugin's settings file exists, and if the file is absent it runs `exit 0`. In the code below, `my-plugin` stands for the actual name of the plugin.

```bash
if [[ ! -f ".claude/my-plugin.local.md" ]]; then
  exit 0  # Not configured
fi
```